An IT administrator pushes a configuration change mid-morning that requires Claude Desktop to restart. Staff are in the middle of long tasks, and he would like to give them a full working day rather than emailing everyone to restart by hand.

For third-party (3P) deployments, Claude Desktop v1.40609.0 (2026-08-27) added `relaunchEnforcementHours`. It applies to served configuration only. When a served configuration change needs a restart, the key sets how many hours users may keep running on the previous configuration. The range is 0 to 336, and leaving it unset means 1 hour. Setting `relaunchEnforcementHours` to 8 gives his staff eight hours. At the deadline Claude shows a restart dialog, and it restarts on its own after 2 minutes of inactivity.